Brand materials can be spread over many enterprise platforms, including Slack, Granola, Gong, Figma, SharePoint, Box, Google Drive, Confluence and Notion. The Brand Voice plugin in the Claude marketplace has a skill that coordinates an autonomous search for such materials across those nine platforms. That skill goes by the name discover-brand.